`create`, `str_replace` and `insert` are the three values of `tool_use.input.command` that modify files in the Claude API's text editor tool (`text_editor_20250728`). Each one arrives with its own inputs:

| `command` | Other inputs |
|---|---|
| `create` | `path`, `file_text` |
| `str_replace` | `path`, `old_str`, `new_str` |
| `insert` | `path`, `insert_line`, `insert_text` |

In all three, `path` is untrusted model output. The application confirms that it lies within a fixed project root before running the command.